Chat, Claude Cowork, and Claude Code are the three Claude product surfaces compared in the Idea stage chapter of Anthropic's guide "The Founder's Playbook: Building an AI-Native Startup." According to the guide, "The three share the same Claude underneath; what changes is the workspace around it." Chat suits quick exchanges, Claude Cowork suits research and finished documents, and Claude Code suits writing, testing, or shipping software.